Closing the terminal is the quickest way to discard the environment changes of an admin session with the `ant` CLI for the Claude API. It works because removing the API key variable and exporting the admin token affected that one shell and no others. If you would rather keep the shell open, reverse the two changes by hand: unset `ANTHROPIC_AUTH_TOKEN`, and, if you authenticate with an API key, set `ANTHROPIC_API_KEY` again.